**Q: Two teammates, two cURL scripts for Claude on Agent Platform. One sends `vertex-2023-10-16`, the other `2026-10-21`. Whose is broken?**

Neither. When you call Claude Models on Google Cloud (Google managed) with cURL, `anthropic_version` accepts either of those values: the string `vertex-2023-10-16`, or API version `2026-10-21`. Both of these body lines are valid:

```json
"anthropic_version": "vertex-2023-10-16"
```

```json
"anthropic_version": "2026-10-21"
```

What you should check in both scripts is where the value sits. On this offering, `anthropic_version` goes in the request body and not in a header. While you're comparing them, also confirm that neither body contains `model`, because the Agent Platform endpoint URL names the model. Code that uses the Anthropic SDK skips this choice, as the SDK sets `anthropic_version` itself.